`attested`, `changed`, `renewed`, `cleared`, and `lapsed` are the listed values of `action` on an `org_security_control_attestation_updated` activity in the Activity Feed of Anthropic's Compliance API. Each describes what happened to a Security posture attestation:

- `attested`: an attestation was recorded for a control that had none.
- `changed`: it was saved again with another value.
- `renewed`: it was saved again with the same value.
- `cleared`: a person cleared it.
- `lapsed`: it ended automatically, not by a person.